**Q: I teach third grade. Surely the request for reading scores after the plan is just a courtesy that the `k12-lesson-differentiation` skill can skip?**

No. For K–5, the English language arts (ELA) reference of Anthropic's `k12-lesson-differentiation` skill tells Claude not to treat that follow-up as optional, because the default tiered plan is a best guess. Claude is to ask specifically for oral reading fluency (ORF) scores, running records or phonics screener results. The reference calls this the highest-stakes formative assessment follow-up in ELA. Its reasoning is that whether a below-level student has a decoding gap or a comprehension gap changes the entire scaffold approach, and that comprehension scaffolds built for a student with a decoding gap waste instructional time.